Tunde, a backend developer, wants to make the official Anthropic SDK for C# more forgiving. His draft pull request rejects, before sending, a value that the API already refuses. It also fills in a field that the caller left empty and strips another field from the outgoing request.

A reviewer following REVIEW.md in anthropics/anthropic-sdk-csharp would report these changes as Important, the same list that sits alongside functional bugs. Two rules apply. The first covers "a client-side copy of validation that the API does", which describes his early rejection. The second covers code that validates, reorders, defaults or drops part of a request the caller built, which describes both the filled-in field and the stripped one.

To clear review on these points, Tunde removes the duplicated validation and sends the request with its parts as the caller built them.